An indie developer launching a meditation app needs a pitch deck and a cost spreadsheet by Friday and assumes some plug-in must be installed before Claude can produce real Office files. On claude.ai nothing has to be installed. Agent Skills are packaged instructions and resources that Claude draws on when relevant, and claude.ai supports both kinds: pre-built Skills from Anthropic and custom Skills that users supply.

The pre-built Skills handle common document tasks in PowerPoint, Excel, Word and PDF. They are active when you create documents, and Claude uses them with no setup required, so the developer simply asks for the deck and the spreadsheet.

Custom Skills take an extra step. If the developer later wants the app's brand voice applied, they upload a Skill as a zip file, which requires a Pro, Max, Ultra, Team or Enterprise plan with code execution enabled.